An empty list of revoked connections can be the expected result of a revocation in the beta for signing in with Claude. If the sign-in never formed a connection between the person and the app, there is none to end: the access token that was sent is ended, and the response's `revoked_connection_ids` holds nothing. A sign-in connection comes into being only when the sign-in included the `offline_access` scope.